**A `read_write` mount: what one write does**

A `read_write` mount is a memory store directory that a Claude Managed Agents agent may modify (memory stores are in beta). One write there has three effects: the change is persisted to the store, it produces a memory version (an immutable record of the change) attributed to that session, and it stays in sync for other sessions sharing the store. Self-hosted sandboxes work differently. Their directory is a local copy that the environment worker syncs with the store, not a live mount, so the store and other sessions receive a change only at a sync.